**The `betas` parameter**

`betas` is how the Claude SDKs accept the names of beta features, the experimental capabilities of the Claude API. The SDK takes the names and sends the `anthropic-beta` HTTP header on the developer's behalf. Four languages spell it differently: C# and Go use `Betas`, Java uses `.addBeta()`, and Rust uses `.add_beta()`. A Python argument looks like this:

```python
betas=["context-management-2025-06-27"]
```